**Q: Our stack is entirely on AWS. Does Anthropic have any structured training on running Claude there, and how much time should I set aside?**

Yes. Claude Academy offers a course titled "Claude with Amazon Bedrock," and it is listed at 8 hours. Its subject is integrating and deploying Claude through Amazon Bedrock. The material spans API implementation, tool use, RAG pipelines (retrieval augmented generation, where retrieved text is supplied to the model), agents, and production-ready applications on AWS. If your goal is to get Claude working inside software that your team ships on AWS, this is the course that matches that setup, and 8 hours is the figure to plan around.